Every hundred milliseconds saved per tool call adds up to more natural, flowing conversation, says Anthropic's case study on Shopify. The savings compound because a merchant question needing several pieces of information leads to several tool calls, some run in parallel and some in sequence, and each gains from Google Cloud's reduced latency. The system orchestrating those calls is Sidekick, the Claude-powered commerce assistant Shopify built for merchants.